When the `build-agent` skill in Anthropic's Small Business plugin finishes, the owner has a named skill that they can trigger or schedule. What comes next depends on how the build went. If the new skill hit a tool that isn't connected, `build-agent` names "connect to my ERP" as the natural next step. That phrase corresponds to the `build-connector` skill, which turns the missing system into a working source.